One successful trial run is all the evidence a developer has for his set of quoting instructions for a wedding-photography marketplace. He typed a tidy sample request, Claude produced a sensible quote, and the sales team now wants a copy.

The instructions are an Agent Skill, a folder built around a `SKILL.md` file that Claude reads when it is relevant. Good Skills are tested with real usage, and the testing checks before sharing one are these:

- Create at least three evaluations.
- Test with Haiku, Sonnet and Opus.
- Test with real usage scenarios.
- Incorporate team feedback, if applicable.

He writes evaluations for a half-day booking, a destination wedding and a request with no date. Each runs on all three Claude model families. Next come actual customer enquiries, typos included. Because colleagues will rely on the Skill, he folds their comments into `SKILL.md` before release.